Priya wrote a helper script that downloads her agent's entire configuration, edits one line and sends everything back, because she worries that any setting she leaves out will be wiped.

That round trip is unnecessary with the Update Deployment endpoint of Claude Managed Agents (`POST /v1/deployments/{deployment_id}`, shown with the beta header `managed-agents-2026-04-01`). A deployment is a configured instance of an agent, and every body parameter for updating one is optional. A field that the request omits keeps its current value. The available fields are `agent`, `async_tools`, `budget`, `description`, `environment_id`, `initial_events`, `metadata`, `name`, `resources`, `schedule` and `vault_ids`.

To change only the description, Priya sends only this body:

```json
{"description": "Compiles yesterday's orders into a report every weekday morning."}
```

The other ten fields stay as they were.